**`source.client: null` in an Inference hooks request**

A `source.client` that is `null`, or missing from the frame, tells the AI security server that the app is unknown or is none of the listed kinds (`"mobile"`, `"desktop"`, `"web"`, `"cli"`, `"ide"`). Any app can produce this result, mobile apps included. Connection tests, scripts, and scheduled runs can produce it too. A server that returns verdicts for Inference hooks, which are limited to Claude Enterprise organizations, needs a default policy to apply in this case.